A developer relations specialist at a legal tech startup has been told to get the company's finished integration listed with Anthropic's legal plugins. She needs the actual steps.

CONNECTORS.md in the anthropics/claude-for-legal repository lays out how a provider submits a connector, the MCP server that exposes its system to Claude, to Claude for Legal:

1. Publish the MCP server and document its tools, auth flow and data coverage.
2. Open a pull request adding the server to the relevant plugin's `.mcp.json`, the file listing that plugin's connectors. The entry gives the URL, the auth method and a one-line description of what the server gives Claude.
3. Include a note on which practice areas or plugins it is most useful for.

After that, the maintainers test the connector against the plugin workflows and merge. Her first job is publishing the server and its documentation.